Who belongs to which Claude organization, and in what role? An IT developer at a regional chain of climbing gyms is building a staff directory widget and wants it to answer that without emailing each administrator.

On Claude Enterprise, the Compliance API exposes this organization data. It can enumerate linked organizations, members, roles, and directory groups, and it can read the effective settings in force for each organization.

A Claude Enterprise tenant has one parent organization, the top-level container that centralizes identity. Linked beneath it are claude.ai organizations, where users chat and store content, and Claude Console organizations, where users manage Claude API workloads. With a key that covers the parent, the directory endpoints return data from every linked organization of either kind.

These endpoints need a Compliance Access Key with the relevant scope, sent in `x-api-key` alongside the `anthropic-version` header.